# Productised Tool Names Compared by Verb

The tools of Productised, a plugin in the Claude marketplace, have names that begin with a verb followed by an object, with `brain_ask` as an exception. Comparing three families of its tools shows which verbs go with which objects. The families below are grouped by what the names refer to.

| Family | Names that add or make | Names that delete | Other names |
|---|---|---|---|
| Products, pages and nodes | `create_product`, `generate_product`, `clone_product`, `create_page`, `add_node`, `generate_plan` | `delete_product`, `delete_page`, `delete_node` | `apply_theme`, `get_design_system` |
| Brain | `add_brain_memory`, `add_brain_source` | `delete_brain_item` | `brain_ask` |
| Retrieval | none | none | `get_analytics`, `get_hot_leads`, `get_form_questions`, `get_credits`, `get_domain_status` |

In the first family, each of the three objects has its own delete tool. Products have the widest choice of verbs, since a product can be the object of create, generate, clone or delete.

The brain family consists of the four tools with "brain" in their names. It has two add tools, one naming a memory and one naming a source, against a single delete tool that names an item. Its fourth member, `brain_ask`, puts the noun first.

Every retrieval name starts with `get_`, and the objects are analytics, hot leads, form questions, credits and domain status. The building family's `get_design_system` shares that prefix.

One more Productised tool, `add_mcp_connection`, uses the add verb and sits outside these three families.